Having heard that page reading is "limited" on Azure, the developer of a 3D-printing helper starts listing which Claude models might be allowed to open filament data sheets. The helper runs on a Microsoft Foundry deployment hosted on Azure.

The list isn't needed, because the limit has nothing to do with models. The web fetch tool, which retrieves webpages and PDFs, is available there through the Messages API for all models. What is restricted is the tool's version: the `type` must be `web_fetch_20250910`.

```json
{
  "type": "web_fetch_20250910",
  "name": "web_fetch",
  "max_uses": 5,
  "citations": {"enabled": true}
}
```

This entry in `tools` stays the same whichever model the helper uses. Switching models won't unlock `web_fetch_20260209`, `web_fetch_20260309` or `web_fetch_20260318` on an Azure-hosted deployment, so dynamic filtering, response inclusion and cache bypass remain unavailable there.